**Reads are allowed, edits are not**

An engineer moves to a new employer, a shipping insurer, and plans to rebuild a tool from his last job that pushed Claude's instructions into Slack channels. An admin mentions that this Claude Enterprise organization runs with zero data retention. Does that affect the plan?

It does. The tool would use the Claude Tag API (beta, Claude Enterprise only), which manages Claude Tag, meaning Claude working as a teammate in Slack. An organization with a restricted compliance configuration, such as zero data retention, can send only `GET` and `DELETE` requests to this API. Requests with any other HTTP method aren't available to it.

He should check each endpoint's method before designing the tool and keep to those two. `DELETE` still deserves care, because removing a channel from Claude Tag deletes the channel's sessions and memory and can't be undone.